**Design note: request handling for a low-latency Claude API agent**

This agent serves many conversations that share one long system prompt. The rules below protect its prompt cache, which stores the repeated start of a prompt (the prefix) so it isn't processed again.

**Breakpoint placement.** The system prompt's last block carries an explicit `cache_control` marker. Automatic caching alone is rejected: it sets its breakpoint on the request's final block, which fails when the static part is all that requests share.

**Fixed configuration.** Model, tools, thinking configuration and effort are chosen once per deployment. Switching any of them between requests invalidates part or all of the cache.

**Append-only history.** Code may add to the end of `messages` and may not modify prior turns. An edit restarts the cache at the edited turn and, on recent models that support preserved thinking, can cause a rejected request. Instructions that arise later are appended as a mid-conversation system message.

**Warm-up.** At startup the service pre-warms the cache, and it may repeat this on a timer inside the cache's lifetime. It sends the shared prefix with its explicit breakpoint and `max_tokens: 0`, so no output is generated and users don't wait on a cold prefix. The call reuses the production model, thinking configuration and effort, and goes through `messages.create` in the Python SDK because a `max_tokens=0` request can't stream.

**Transport.** Conversations use message threads, which keep history on the server. The first call sends everything and creates the thread. Later calls send only new messages plus the prior response's ID, without system prompt, tools or earlier turns:

```python
first = {"system": system, "messages": history, "thread": {"type": "create"}}
later = {"messages": [new_message], "thread": {"type": "continue", "previous_message_id": previous.id}}
```

**Incident response.** When cache reads fall to zero with no evident reason, the on-call engineer uses cache diagnostics to see what changed.